To save money, an insurance-quote assistant on Claude Sonnet 4.6 lets Claude reason on the opening question and turns reasoning off for the follow-ups. The developer is surprised that input counts on those later requests still reflect the first turn's reasoning.

Switching thinking off doesn't empty the history. On the Claude API, thinking blocks from earlier turns can still stay in the context with thinking off, and they can be billed as input. Claude Sonnet 4.6 is among the models that keep blocks from all earlier turns by default, and thinking block clearing is the feature for changing that default.

Blocks can also disappear for other reasons. Switching models mid-conversation or editing the history can cause a block to be dropped, and the preserved thinking rules determine when that happens.